Web applications, APIs, automation workflows, and AI-powered software are the four things that one platform in the Claude marketplace says it is meant for building. Its listing labels it a "full-stack development platform." The platform described in these terms is Catalyst by Zoho, and the characterization is the listing's own claim.